Calling a product the "best", the "fastest" or the "only" one, with no evidence or qualification, counts as an unsubstantiated claim. A financial claim, health claim or guarantee that may need a legal disclaimer falls under missing disclaimers, and a competitor comparison open to challenge is a comparative claim. These three definitions belong to the always-checked legal and compliance flags of the `brand-review` skill, which is part of Anthropic's Marketing plugin.